A language-tutoring app streams Claude's replies to students through an in-house proxy that forwards only the text. The developer building a test suite finds that her script receives each reply but nothing about how it was produced.

Her eval runner, the script that runs the app on each test input, needs `model`, `usage` and `stop_reason` per case. Lacking those, the eval report can't derive cost or flag truncated outputs. When the entry point is a streaming proxy or wrapper that doesn't surface these fields, the fix is a small additive change to its final event.

She extends the proxy's last event to also carry the three fields. The runner keeps calling the real entry point, reads that final event, and stores the values with each case's result.